**Entering text on a page with the Claude beta browser toolset**

Putting a literal string into whatever currently has focus is one of the jobs covered by the Claude beta Messages API's browser toolset. The characters go in a string field named `text`. A second field, `tab_id`, is optional and picks the tab to act on, falling back to the active tab if left out. The action that takes these two fields is named `type`.

Example input for `type`:

```json
{ "text": "weather tomorrow", "tab_id": null }
```